The VideoClient in the Zoom Video SDK for Web gives access to eight specialized feature clients, according to the Zoom plugin's video-sdk/web skill. Each one is returned by a getter method on `client` and covers one area of a session, from media and chat to breakout rooms and the whiteboard.

```javascript
client.getMediaStream()              // video, audio, screen share, devices
client.getChatClient()               // send/receive messages
client.getCommandClient()            // custom commands (reactions, etc.)
client.getRecordingClient()          // cloud recording control
client.getLiveTranscriptionClient()  // live captions
client.getLiveStreamClient()         // RTMP streaming
client.getSubsessionClient()         // breakout rooms
client.getWhiteboardClient()         // collaborative whiteboard
```